**Sizing a tree for a docked Claude Code pane**

When a Claude Code mod draws a `Pane` next to the transcript, its `ui.render` hook sees `e.props.placement` equal to `'dock'`. A tree that exceeds the pane's height scrolls in one piece, so fitting it means knowing how many rows the pane offers; that count is `e.props.scroll.bodyRows`. For width, whether the target is a `Pane` or the band, the prop to draw to is `e.props.bodyColumns`.